Comparing the Claude API, Amazon Bedrock, Claude Platform on AWS, and Claude Models on Google Cloud (Anthropic managed) as places to run reusable, versioned agents shows no gap in release status or model coverage. Each platform lists Beta as the status and all models as the coverage. Some agent setup details do work differently on Amazon Bedrock. The API with this uniform status and coverage is the Managed Agents API.